# Zoom's Meeting SDK Samples, as Catalogued in the Zoom Plugin

Anthropic's knowledge-work-plugins repository on GitHub holds a partner-built Claude plugin for planning, building and debugging Zoom integrations, in the directory `partner-built/zoom-plugin`. One of its reference files, `skills/general/references/community-repos.md`, is a curated list of official Zoom repositories. Every entry sits under github.com/zoom, and the entries are grouped by product or SDK, with headings that include Meeting SDK, Video SDK, REST API and Webhooks. Each row gives a repository name, a star count and a short description.

The Meeting SDK group opens the list, and its two most-starred entries are the general web ones. The repository `meetingsdk-web` is the NPM package for embedding meetings. Its companion, `meetingsdk-web-sample`, is the Web SDK sample, and it covers the two views named Component View and Client View.

Four further samples each target one front-end approach. React developers have `meetingsdk-react-sample`, Angular developers have `meetingsdk-angular-sample`, and Vue.js developers have `meetingsdk-vuejs-sample`. A project written without a framework is matched by `meetingsdk-javascript-sample`, the vanilla JavaScript sample.

Signature generation has a repository of its own. The sample `meetingsdk-auth-endpoint-sample` generates Meeting SDK JWT (JSON Web Token) signatures. It is specific to the Meeting SDK: the Video SDK group lists a separate repository, `videosdk-auth-endpoint-sample`, which generates Video SDK JWT signatures.